A contractor on a fixed schedule is tempted to skip the setup check and go straight to analysing a client's old inventory system. He also wonders why the check doesn't stop once it finds the first thing missing. The `modernize-preflight` command in Anthropic's code-modernization plugin for Claude Code addresses both points. According to the command, modernization runs fail late and confusingly when the check is skipped: metrics silently degrade without analysis tools, tests can't run without a build toolchain, and dependency maps come out wrong when half the source isn't in the tree.

For that reason the command tells Claude to run every check even when an early one fails. Its stated aim is "one complete readiness report, not the first error." The contractor is told exactly what to fix before the plugin's other commands run into those gaps.